**Hello! My manager wants confirmation that every workspace in our Slack Enterprise Grid was covered by the Claude Tag audit. I looped over what the API returned. Good enough?**

Not yet. Your loop covered the workspaces that the Claude Tag API lists, and Grid workspaces that aren't set up are missing from that list. The API, a beta available to Claude Enterprise organizations only, can't serve as the sole record of your Grid's workspaces.

Open claude.ai and check for any Grid workspaces that aren't set up, then add them to the audit before you confirm coverage. A script that walks List Slack Workspaces and then calls List Slack Channels for each result never reaches the missing workspaces. Since you're on a Grid, also list the channels stored under the Grid's ID.